**Launch flags that block `/tui` in Claude Code**

Rafael, a game developer, starts Claude Code with house instructions loaded from a file and a short list of permitted tools. His attempt to change to the fullscreen display fails, and the refusal gives this reason in parentheses:

```text
launch flags: a custom system prompt, a tool allowlist, or restricted settings
```

The `/tui` command switches renderers by restarting Claude Code, and the session was started with a flag that Claude Code doesn't pass back to the restarted process. These flags include:

- `--system-prompt`
- `--system-prompt-file`
- `--append-system-prompt-file`
- a `--tools` allowlist
- `--setting-sources`
- `--permission-prompt-tool`

Rafael's launch uses `--system-prompt-file` and `--tools`, so Claude Code shows `Cannot switch renderers in this session` and changes nothing. He runs `/tui fullscreen` in a session started without those flags, where Claude Code saves the `tui` setting.